**I'm writing a lookup table that maps Claude API model IDs to Amazon Bedrock ones. Is there a rule for the recent models, or must I hardcode each?**

There's a rule with one exception. For the Claude 4.6 generation and later, the Bedrock model ID is the Claude API ID with `anthropic.` in front:

```text
anthropic.claude-{name}-{major}[-{minor}]
```

That gives `anthropic.claude-sonnet-4-6`, `anthropic.claude-sonnet-5`, `anthropic.claude-opus-4-7`, `anthropic.claude-opus-4-8` and `anthropic.claude-opus-5`. Hardcode Claude Opus 4.6, which keeps a `-v1` suffix on Bedrock: `anthropic.claude-opus-4-6-v1`.

These are base model IDs. On the `bedrock-runtime` endpoint you pass an inference profile ID, meaning the base ID with a prefix such as `global.` or `us.` added. Models older than the 4.6 generation follow a different format.